After editing several helper files, Gabriela can't tell which model is doing her documentation cleanup. Her workaround has been to reread the definition and her environment variables and reason it out, and she doesn't trust the result.

Claude Code can show her directly. The helper is a subagent, a specialized assistant that Claude delegates to, and the `/tasks` command reports what it is running on:

```text
/tasks
```

The subagent's row names its model. If an effort level has been set for that subagent, the row includes that too. Since several sources can set a subagent's model, including the definition's `model` field and the `CLAUDE_CODE_SUBAGENT_MODEL` variable, the row saves her from working out which one won. This display requires Claude Code v2.1.242 or later.